Admins who want a skill available across an entire workspace, updated automatically and managed from one place, have been able to arrange that since December 18, 2025. That is the date on which workspace-wide deployment shipped for Claude. Anthropic's "The Complete Guide to Building Skills for Claude" groups these capabilities under the name organization-level skills.